**The `archived` status after revocation in the Claude API**

A `status` of `archived` is what a Claude API key carries once it has been revoked, and from then on any request made with that key is refused. The change is irreversible: the key is off for good. The call that puts a key into this state is Revoke API Key, sent as `POST /v1/organizations/api_keys/{api_key_id}/revoke` with the key's ID in the path.